**Making a locally run Managed Agents tool visible in a trace**

Time spent in a custom tool that your code executes during a Claude Managed Agents session has no OpenTelemetry span unless you create one. To record it with the Python SDK, take the `agent.custom_tool_use` event (here `call`) and wrap the function in `tracer.start_as_current_span`, setting the operation, tool name, call ID and session ID:

```python
attrs = {
    "gen_ai.operation.name": "execute_tool",
    "gen_ai.tool.name": call.name,
    "gen_ai.tool.call.id": call.id,
    "anthropic.session.id": session.id,
}
with tracer.start_as_current_span(f"run_tool {call.name}", attributes=attrs):
    output = get_latest_version(**call.input)
```

For a tool called `get_latest_version`, the trace then shows an INTERNAL span named `run_tool get_latest_version`. These attribute names follow Claude's beta OpenTelemetry tracing and may change in later versions.